**`PayloadScope` in an exported Claude Desktop profile**

`PayloadScope` is a field in the `.mobileconfig` file that Claude Desktop exports for macOS. For an MDM deployment its value should be `System`. Check the field before uploading the file to the MDM, and change it if it holds anything else. The check belongs to deploying one machine profile, meaning a profile for the whole computer, to each Mac.